# Tool search in Claude Desktop on third-party deployments

Tool search lets Claude load the definition of an MCP tool only when it needs that tool, which saves context. In Claude Desktop on third-party (3P) deployments, administrators control it with the managed-configuration key `toolSearchEnabled`, a boolean available since version 1.21459.0 and shown in the app as "Enable tool search".

What happens when the key is unset depends on how the app connects to its inference provider:

| Connection | Tool search with the key unset |
| - | - |
| Gateway | On; set `false` to turn it off |
| Vertex AI, Bedrock or Bedrock Mantle, base URL at Amazon's or Google's own host | On |
| Vertex AI, Bedrock or Bedrock Mantle, any other base URL | Off; set `true` to turn it on |
| Foundry | Off; set `true` to turn it on |
| Claude API | The key has no effect |
| Vertex AI, Bedrock or Bedrock Mantle, no base URL | The key has no effect |

PrivateLink and Private Service Connect names count as Amazon's or Google's hosts, so they belong in the second row.

Claude asks for tool search by sending a beta. On Foundry the beta is `advanced-tool-use-2025-11-20`, and elsewhere it is `tool-search-tool-2025-10-19`. If the beta is refused with HTTP 400 or 422, Claude retries the request without tool search.

The key reaches further than its name suggests. On Foundry, and on Vertex AI, Bedrock or Bedrock Mantle when a base URL is set, `toolSearchEnabled` also switches Claude Code's other betas. An administrator who changes it on those connections changes more than the way MCP tool definitions load.